**We moved our workspaces off an old bucket, yet Anthropic sent `external_storage.failed` for it. Why is it still being checked?**

A bucket that workspaces have stopped using can be in the `draining` status, and Anthropic's daily check includes every bucket in that status. The check is what starts `external_storage.failed` and `external_storage.recovered`, the customer-owned storage events in organization webhooks (beta on the Claude API).

Its coverage has two parts:

- each bucket that a workspace uses for Sealed Safety Data
- each bucket in the `draining` status

The opposite surprise is also worth planning for. If a bucket receives only Transcripts and Safety Cases, don't rely on these events to tell you that it has a problem.